The work-product header in Anthropic's product-legal plugin is a line prepended to launch review memos, feature risk assessments, marketing-claims analyses and triage replies. The practice profile chooses it by role. Lawyers get:

`PRIVILEGED & CONFIDENTIAL — ATTORNEY WORK PRODUCT — PREPARED AT THE DIRECTION OF COUNSEL`

Non-lawyers get:

`RESEARCH NOTES — NOT LEGAL ADVICE — REVIEW WITH A LICENSED ATTORNEY BEFORE ACTING`

It is toggled off for externally facing deliverables such as public FAQs, customer-facing letters and marketing-side communications. The correct marking should be confirmed for the jurisdiction and matter before distribution.